**Why last month's conversations are still there**

A team building a recipe-planning app runs its agent on Claude Managed Agents (beta). While tidying up a test project, a developer notices that transcripts from weeks-old trial runs are still around. He had assumed each conversation vanished once the agent finished.

This is the expected behavior. A Managed Agents session is a stateful resource, and its transcript persists until you delete it. To get rid of his trial transcripts, he has to delete them himself, so deletion belongs in his cleanup routine.

The retention status of the product matches this. Claude Managed Agents is not eligible for zero data retention (ZDR). One exception exists: self-hosted Managed Agents under Legacy ZDR. Both parts of that condition matter, since the exception names self-hosted deployments and Legacy ZDR together. Outside that case, the developer should treat Managed Agents as not ZDR-eligible.